**Quick check: 3P updates are weekly and have three parts, yes?**

Yes, with one small qualifier. The 3P updates guide in the internal-comms skill of Anthropic's anthropics/skills repository says a 3P update represents a team's work across a time period, and that this period is "almost always one week." A week is therefore the normal span, although the wording leaves room for an occasional exception. The three parts are the ones that give the format its name: Progress, Plans and Problems. Every update includes all three sections.